Leila is building a volunteer-lookup tool for a food bank and has to decide what arguments a model may send: how long a search string can be, how many results fit on a page, and what happens when an option is left out.

The `example_search_users` tool in the MCP TypeScript SDK v2 example of Anthropic's mcp-builder skill (anthropics/skills repository) gives a pattern, declared with Zod's `z.strictObject`:

```typescript
inputSchema: z.strictObject({
  query: z.string().min(2).max(200).describe("Text to match against user names and emails"),
  limit: z.number().int().min(1).max(100).default(20).describe("Maximum number of users to return"),
  offset: z.number().int().min(0).default(0).describe("Number of matches to skip, for pagination"),
  response_format: z.enum(ResponseFormat).default(ResponseFormat.MARKDOWN)
    .describe("'markdown' for readable text, 'json' for structured data")
}),
```

`query` takes 2 to 200 characters. `limit` is an integer from 1 to 100 with a default of 20, and `offset` is an integer of at least 0 with a default of 0. `ResponseFormat` is a TypeScript enum of "markdown" and "json", and markdown is the default. Every field carries `.describe()` text.